An engineering lead has to pick a language model for an assistant that operates her company's software, and she would like evidence from real usage. Vapi faced the same choice for Composer, its agent that builds voice agents from natural-language conversation. The Vapi team ran production experiments across Claude Opus, Sonnet and Haiku, alongside models from other providers. Feature flags split live traffic between the models, and the team measured tool success rate, error classes and user-level outcomes. Three criteria mattered most for Composer: function-calling reliability, output consistency under tool orchestration, and latency. Cost mattered once those first three were satisfied. According to the Claude customer case study on Vapi, the company selected Claude for its function-calling reliability.